`runner.next_message` advances the beta tool runner in the Claude API's Ruby SDK by one turn, which makes it the basis of a loop that adds prompt caching to tool results. After each turn, the code confirms that the last message is a user message with array content, then marks every `:tool_result` block.

```ruby
loop do
  message = runner.next_message
  break unless message

  tool_results_message = runner.params[:messages].last

  if tool_results_message && tool_results_message[:role] == :user && tool_results_message[:content].is_a?(Array)
    tool_results_message[:content].each do |block|
      if block[:type] == :tool_result
        block[:cache_control] = {type: "ephemeral"}
      end
    end
  end

  break if message.stop_reason != :tool_use
end
```

The `runner` comes from `client.beta.messages.tool_runner`.